**Upload, test, promote: the plugin release sequence**

Three stages make up a controlled release of an organization-owned Claude Enterprise plugin. The build is stored through the Plugins API or a Git synchronization, advancing `latest_version_id`. It is tested while members keep the version they have. Someone then chooses it by setting `served_version_id`, the same step used to go back to an older version or forward again. What keeps stored builds from being served is the pin, which a version choice through the API creates and which can never be removed.